**Choosing the `create` method for a Claude loop with slow tools**

The choice depends on what else the request uses. Deferring tool results with `status: "running"` and the wait tool, known as async tools, works on the Claude Messages API with no beta header and no beta method. Adding a feature that is itself in beta changes the call. With server-side `fallbacks`, for example, the application sends the beta header of that feature and switches to `client.beta.messages.create`.

```python
# async tools alone
response = client.messages.create(model="claude-opus-5-6", max_tokens=16000, tools=tools, messages=messages)
```